**Q: The plan-zoom-product skill in the Zoom plugin for Claude shows a slash command in its usage block, so I assume it's flagged as user-invocable. Correct?**

No. The skill, which belongs to the partner-built Zoom plugin in the anthropics/knowledge-work-plugins repository, does document its usage as a slash command:

```text
/plan-zoom-product $ARGUMENTS
```

However, its frontmatter, the block of settings at the top of its `SKILL.md` file, sets `user-invocable` to `false`. The same block carries the argument hint, which describes the input that the skill expects:

```yaml
argument-hint: "<product idea, app type, or integration goal>"
user-invocable: false
```

Both appear in the same file: a documented `/plan-zoom-product $ARGUMENTS` usage line that takes a product idea, app type or integration goal, and the setting `user-invocable: false`.